# Decision guide: where to make the change that keeps some users' Claude Desktop sessions

Claude Desktop on third-party (3P) deletes idle chats, tasks, and Code sessions under `chatSessionRetentionDays`, `taskSessionRetentionDays`, and `codeSessionRetentionDays`. To keep certain users' sessions, for example under a legal hold, change all three keys for those users. The right place is the source that configures their devices. Where `coworkSessionRetentionDays`, the earlier name of `taskSessionRetentionDays`, appears, change it there, and change both if both appear.

| Devices are configured by | Where to change | Value |
|---|---|---|
| Bootstrap server | The server's response, because the app then ignores these keys in the MDM profile | `3650` (the longest period), or omit the keys |
| MDM profile | The profile | `3650`, or omit the keys |
| MDM on Macs with a machine profile for the app | The machine profile, then remove the three keys from any user profile | `3650`, or omit the keys |
| Enterprise Admin Console | A per-group permission policy ranked above the users' other policies | `3650` |
| Claude apps gateway | The `desktop` block of a policy matching only those users, placed before every other policy that matches them | `3650`, using `coworkSessionRetentionDays` |

Omitting a key has different results. With a bootstrap server or MDM profile, sessions are kept until the user deletes them. In the Enterprise Admin Console, the users keep the period that they had. On a gateway, they can get a shorter period from a later policy, such as the catch-all policy.

To cover everyone in the Enterprise Admin Console, set the three keys to `3650` organization-wide and in every per-group policy that sets any of them.

These keys govern only automatic deletion by the app. Deletions by users and Claude Code's own cleanup continue.